Sitting in front of an empty file, a computer science student named Lerato wants to add an autonomous helper to her Claude Code plugin. She needs to know which settings are mandatory and where the instructions go.

The agent-development skill in Anthropic's plugin-dev toolkit (repository anthropics/claude-plugins-official) defines such an agent as a Markdown file with YAML frontmatter, the block of settings between the `---` lines at the top. Four fields are required: `name`, `description`, `model` and `color`. A fifth, `tools`, is optional. The Markdown body below the frontmatter becomes the agent's system prompt, which defines its behavior.

```markdown
---
name: agent-identifier
description: Use this agent when [triggering conditions]. Typical triggers include [scenario 1 in prose], [scenario 2 in prose], and [scenario 3 in prose]. See "When to invoke" in the agent body for worked scenarios.
model: inherit
color: blue
tools: ["Read", "Write", "Grep"]
---

You are [agent role description]...
```

Lerato saves the result as `agents/agent-name.md`.